**Decision guide: Claude Code refuses you during or after sign-in**

Three different messages tell you that Claude Code was denied access. The right response depends on the exact wording and on the kind of account you used.

**`API Error: 403 Request not allowed`, after logging in.** Start from your account type:

- On a Claude Pro, Max or Ultra plan, open claude.ai/settings and confirm that the subscription is active.
- On an Anthropic Console account, confirm that you hold the "Claude Code" or "Developer" role. An admin assigns it on the Console's Members page, platform.claude.com/settings/members.
- Behind a corporate proxy, review the proxy setup, since such proxies can interfere with API requests.

**`Authorization failed` on the sign-in page, with `Claude Code access has not been granted for this account. Contact your administrator.`** This message concerns Claude Enterprise. Your organization has set your role to Custom, which means that your access comes only from the custom roles assigned to your groups, and none of them grants Claude Code. No change inside Claude Code helps. Ask an Owner of the organization to do one of two things at claude.ai/admin-settings/roles: assign a custom role that grants Claude Code to one of your groups, or move you from Custom to a standard role such as User. Then run `claude` and log in again.

**`This organization has been disabled`, although your subscription is active.** The API turned the request down because the credential that Claude Code sent belongs to a disabled organization. That credential can be an API key that overrides your subscription login. Find that credential and replace it.